Three headers and an agent ID are what you need to stop an agent on a self-hosted Claude Managed Agents server from a shell. Send `anthropic-version: 2026-10-21`, the beta header `anthropic-beta: managed-agents-2026-04-01`, and the server API key in `x-api-key`. There is no SDK or `ant` CLI method for this, so you write the request yourself and aim it at your own server. Be aware that even idle sessions lose their sandboxes, and files outside a `/workspace` volume don't return on unpause. The target is the agent's `/pause` endpoint:

```bash
curl "$ANTHROPIC_BASE_URL/v1/agents/agent_local_011CYm1BLqPXpQRk5khsSXrs/pause" \
  -sS \
  --fail-with-body \
  -X POST \
  -H "x-api-key: $ANTHROPIC_API_KEY" \
  -H "anthropic-version: 2026-10-21" \
  -H "anthropic-beta: managed-agents-2026-04-01"
```